While reviewing a colleague's pull request, Wen notices that the script for blocking a file-sharing site in Claude's sessions has two placeholder strings where the beta name and API version belong. She wants to fill in the exact values.

The script uses Create Bundle Domain, a beta Claude Tag endpoint in the Claude API. It adds a Bundle Domain, meaning a network rule that allows or blocks requests in the sessions that can use a Bundle. Anthropic's example for the endpoint pairs these two values:

```
anthropic-beta: experimental-claude-tag-2026-10-21
anthropic-version: 2026-10-21
```

Both carry the same date, 2026-10-21, and the beta value begins with `experimental-claude-tag-`. Wen puts them on the POST to `/v1/organizations/claude_tag/bundles/{bundle_id}/domains`. She also leaves a review note that a Bundle attached closer to the channel can override the block.